A small fabrication shop has no live system connections, only CSV files its software drops overnight, and the office manager doubts the plugin can work that way. Under the degradation map of Claude for Manufacturing (its table of what each skill does when a setting is missing), every skill runs its file-only path when connectors are not live and names which sources were file-sourced. A system whose connector options were never reviewed stays on exports and appears on the gaps list as "connector options not reviewed".

If the export folder path is not configured, `data-consolidate` and `daily-production-report` ask once per run, and they produce an export request specification if no folder exists. Without an export file inventory, those two skills identify files by header signature and ask the manager to confirm each one.